Lena, a contractor porting a client's billing library, pastes in a migration prompt and finds that the session won't start its parallel agents. She has skipped one setup task and wonders why it blocks everything.

In the Claude Code Migration Kit, prompts 03 and 04 verify that `.claude/settings.json` exists in the repo being migrated, and they refuse to fan out (launch the parallel agents) without it. That file holds the deny rules that block certain commands inside agent loops. The kit's `templates/settings.README.md` reports what happened when the step was missed: in Run 2 the install was silently skipped, and the deny rules were never active for the entire run.

Lena's fix is to install the file herself and then rerun the prompt:

```
cp templates/settings.json <target repo>/.claude/settings.json
```